A campsite booking site written in PHP has Claude compose welcome packs for arriving guests. Since the packs began streaming live, one was stored with a title and no directions.

The tool is a `BetaRunnableTool`, a run closure around a hand-written schema, with eager input streaming switched on (`eager_input_streaming` in the Claude API). In that mode the API does not validate the input, and `BetaRunnableTool` hands `run` whatever was parsed. TypeScript's `betaTool()` behaves the same way. Java's annotated classes, Go's struct tags and Ruby's `BaseTool` have a related gap: a missing required field gets through.

With any of these five helpers there are two safe choices. The developer can validate inside `run`, confirming that the input matches the schema before anything is stored. Or the developer can leave `eager_input_streaming` off for that tool, which restores the API's buffering and validation but delays each parameter until it is fully generated.